**Why a browser-supplied session ID is a risk**

The Anthropic credentials on a server running the Chat SDK × Claude Managed Agents quickstart have visibility into all sessions in the workspace, other agents' sessions among them. Meanwhile, the session ID for a conversation arrives from the browser, because the app uses the Managed Agents session ID as its conversation ID, and the server places that value into an API path parameter. Given this combination, the quickstart in anthropics/claude-quickstarts states its rule directly: "Never trust a conversation ID".